**I'm new to administering Claude Code. If we move our Enterprise org to per-group settings, what happens to people who aren't in any group at all?**

That depends on whether you set a configuration called Everyone else. Under group-based Claude Code settings, where each group of members gets its own server-managed settings, members who belong to no group receive the Everyone else configuration if you have set one. If you haven't, those members get no server-managed settings at all. An organization that wants ungrouped members to stay under centrally managed Claude Code settings needs to set the Everyone else configuration.